**What Claude's enterprise search draws on**

Enterprise search lets Claude search across a company's connected data sources in one place. Answers therefore draw on the organization's collective knowledge, not just the files of the person asking. Anthropic's October 16, 2025 announcement gave an example: a user asks about the company's policy on remote work and receives one detailed report. That report combines HR documents in SharePoint, email discussions in Outlook and team guidelines from various sources.